`Get-AppxPackage` and `Get-AppxProvisionedPackage` list the installed and the provisioned Claude Desktop packages on a Windows device. Running them is the first step in replacing the standard package of Claude Desktop on third-party (3P) with the offline package. Use an elevated Windows PowerShell session:

```powershell
Get-AppxPackage -AllUsers -Name Claude
Get-AppxProvisionedPackage -Online | Where-Object DisplayName -eq 'Claude'
```